# Troubleshooting: a Mac asks for an administrator's credentials to update Claude Desktop

**Applies to:** Claude Desktop on macOS, connected to Claude for Government, for users who are not administrators.

**Symptom.** Before an update installs, macOS can ask for an administrator's credentials and show **An update is ready to install. Claude is trying to add a new helper tool.** On Claude Desktop 18.57950.0 or later, the app can first show **Claude needs an administrator to update** or **Update with admin password**, and the macOS request follows once the user starts the update from there.

**What the user can do.** Clicking **Cancel** lets the user keep working. The request returns later.

**Fix for a Mac with one user.** Deploy the `.pkg` of Claude Desktop 7.37095.0 or later, following the procedure for updating Claude Desktop on Macs with standard user accounts. After the user has signed in to Claude for Government, updates install without the message. Should it reappear, deploy the `.pkg` again in the same way.

**Fix for a Mac with several users.** The `.pkg` does not remove the message for everyone on a shared Mac, so turn automatic updates off instead:

1. Add `disableAutoUpdates` with the value `true` to the Mac's configuration profile.
2. Have a tenant administrator turn on and lock **Block automatic updates** for a directory group that includes the people who share the Mac. Before picking the group, check how settings apply when someone belongs to more than one group.
3. Deploy each new version yourself.

The last step reaches beyond the shared Mac: it covers every Mac and every Windows computer that the group's members use.